**Our firewall only understands IP ranges. For a Claude Enterprise MCP tunnel, I'd use the ranges Anthropic labels "outbound", since this is an egress rule, right?**

Use the inbound ranges. When your network filters MCP tunnel traffic by IP address, allow outbound TCP 443 to the ranges that Anthropic's IP addresses page lists as inbound. Your rule is outbound from your side, and those ranges are its destination. This covers the tunnel stack's connections to Anthropic: the tunnel client's connections to `elm.relay.anthropic.com` and `maple.relay.anthropic.com`, and the setup component's connection to `api.anthropic.com`. Destinations outside Anthropic, such as `us-docker.pkg.dev` for installs and upgrades or your own MCP servers, are separate connections to account for.